**Briefing for a multi-cloud team: Amazon Bedrock beside Google-managed Claude**

A platform group that serves Claude through both Amazon Bedrock and Claude Models on Google Cloud (Google managed) can write much of its Resumable Messages policy once. The feature is in beta on both (header `resumption-2026-10-08`) and returns a resumption token that lets a later request continue a stopped turn.

| Topic | Google Cloud (Google managed) | Amazon Bedrock |
|---|---|---|
| Who can use a token | The Google Cloud project that received it | The AWS account that received it |
| Batch work | A batch prediction job request neither receives nor sends a token | A batch inference job request neither receives nor sends a token |
| Message threads | Not available | Not available |

**Ownership.** The general rule restricts a token to the organization and workspace that received it. Each cloud swaps in its own unit. On the Google side, the project replaces both the organization and the workspace, so a service that pauses a turn in one project has to resume it from that same project. Storing the project ID, or the AWS account ID, next to each token makes the routing straightforward.

**Missing pieces.** The Google managed offering lacks two things for this feature: tokens inside batch prediction jobs, and message threads. The second gap is independent of the beta. Disabling Resumable Messages does not restore threads, and enabling it does not add them. Bedrock matches on both counts.

**Bedrock-only conditions.** Resumable Messages is not available in AWS GovCloud. On `bedrock-runtime`, use the InvokeModel API, streaming or not, because the Converse API is excluded.